**The test request in a Claude API connectivity check**

The test request is the second step in checking connectivity to the Claude API. It is a request that a developer makes to the API using their own API key, created earlier in a Claude Console account. Once the test request has been made, the developer moves to the last step and checks whether it was successful.